**What does hooking Asana up to Claude Tag actually get us?**

*Our team mentions @Claude in channels already, and someone suggested connecting Asana. What would Claude be able to do with it?*

Once the Asana connector is set up in Claude Tag, Claude can do two kinds of work for you: file tasks in Asana and pull the status of your projects. Those abilities are available in any channel where the Asana connector is switched on, so whether a given channel can use them depends on where the connector applies. A teammate in such a channel could, for example, ask Claude to turn a discussion into an Asana task or to report where a project stands.